**I always canonicalize URLs before comparing them: lowercase the host, strip `:443`, drop the trailing slash. Should my MCP client do the same with `iss`?**

No, this comparison forbids it. The MCP authorization specification (2026-07-28) has the client decode the `iss` issuer value from the `application/x-www-form-urlencoded` authorization response, and that decoding is followed by simple string comparison with the issuer recorded before the redirect. The client MUST NOT apply any of these first:

- scheme or host case folding
- default-port elision
- trailing-slash normalization
- percent-encoding normalization

Those are the normalizations of RFC 3986 Sections 6.2.2-6.2.3. As a result, an `iss` that differs from the recorded issuer only by a trailing slash or by host capitalization counts as a mismatch.